A screenwriting app shows a gauge of how many scripts a writer can load for feedback. The gauge reads "full" at 750,000 words, a number that someone hard-coded long ago. Now the app is moving to Claude Sonnet 5.6, which has a 1M-token context window.

That constant overstates the space. On the current tokenizer, introduced with Claude Opus 4.7, 1M tokens holds roughly 555k words, or about 2.5M Unicode characters. The figure of about 750k words per 1M tokens describes models that came before Claude Opus 4.7. Another rule of thumb puts 200k tokens at roughly 150k words, which is the same ratio as the older figure.

The developer resets the gauge to about 555k words. At 25,000 words per script, that means roughly 22 scripts where the old gauge promised 30. All of these conversions are approximate, so she leaves some margin.